`client.Messages.New` sends a request to Claude in Amazon Bedrock (the `bedrock-mantle` endpoint) in the Anthropic Go SDK. It takes an `anthropic.MessageNewParams` value, whose `Messages` field is a slice of `anthropic.MessageParam`.

```go
import (
	"context"

	"github.com/anthropics/anthropic-sdk-go/v2"
	"github.com/anthropics/anthropic-sdk-go/v2/bedrock"
)

func main() {
	client, err := bedrock.NewMantleClient(
		context.Background(),
		bedrock.MantleClientConfig{AWSRegion: "us-east-1"},
	)
	if err != nil {
		panic(err)
	}

	_, err = client.Messages.New(context.Background(), anthropic.MessageNewParams{
		Model:     "anthropic.claude-opus-5-5",
		MaxTokens: 1024,
		Messages: []anthropic.MessageParam{
			anthropic.NewUserMessage(anthropic.NewTextBlock("Hello, Claude")),
		},
	})
	if err != nil {
		panic(err)
	}
}
```

Both SDK imports are needed, and the error returned by `bedrock.NewMantleClient` is checked before the client is used.